**Upload returned fine. Does that mean the scan passed?**

*New to the Claude Enterprise Plugins API. `POST /v1/organizations/plugins/{plugin_id}/versions` succeeded with scanning on, so I'm done, right?*

Success says nothing about the scan. A version uploaded through the API never waits for its content scan, which runs in the background; read the version afterward to see `content_scan`.

On an unpinned organization-owned plugin the upload is normally served at once, with two consequences. Members lose the plugin until the scan reads `completed` with `pass` or `warn`. The upload also cancels any wait, so a version that was stored pending its own scan, such as one saved in claude.ai, is served only if someone chooses it. Pinning the plugin beforehand keeps members on the current version, but a pin is permanent.